**`always_ask` and `auto` compared: what your client sees when a subagent calls a tool**

Permission policies in Claude Managed Agents (beta) decide when a tool call waits for your client. In a multiagent session, subagents run in separate session threads while your client typically watches the primary thread at `/v1/sessions/{session_id}/events/stream`. The policy determines what reaches that stream.

| Situation for a subagent's call | Cross-posted to the primary thread? |
| --- | --- |
| `always_ask` | Yes, the call needs your permission |
| `auto`, server reaches no determination | Yes, the call needs your permission |
| `auto`, server denies the call | No |

A cross-posted event carries `session_thread_id`, which identifies the thread it came from. Requests for a custom tool's result are cross-posted the same way. A call waiting for your decision has an `evaluated_permission` of `ask`; Java and PHP SDK users read that field as `evaluatedPermission`, and C# and Go users as `EvaluatedPermission`.

The last row of the table is the one that a primary-stream watcher misses. After a denial under `auto`, the event and the error tool result exist only on the subagent's own stream, `/v1/sessions/{session_id}/threads/{thread_id}/stream`. The subagent isn't halted and carries on running. To see such denials, read that thread's events.

`auto` also gives weight to what you have said. Your `user.message` events can lead the server to allow a call that it would otherwise deny. The content of a subagent's thread never serves that purpose. Your client doesn't post messages in it, and the tasks and follow-ups that the primary thread's agent sends to the subagent aren't treated as your intent. An instruction that reaches a subagent only as delegation text therefore doesn't count as coming from you.